One patch for a natural-language-to-SQL helper on the Claude API edits the system prompt in two places and a tool description in a third, all to stop queries from guessing column names. Another patch fixes date formatting and also trims chatty replies. Which of them is a single change?

The first. A round of eval hill-climbing, in which an app is modified and rescored on a fixed eval, tests one hypothesis about why cases fail. That hypothesis goes into one patch, which is kept or reverted whole, however many places it touches. The column-name edits all serve one explanation, so they belong together. Date formatting and verbosity are unrelated fixes and should not share a round. The only exception is a breadth pass, which bundles fixes for gaps that are each too small to measure alone.